# Operator's log: taking the last workspace off an S3 bucket in EFS

An illustrative log from an administrator who uses the Claude Admin API and the Python SDK with Enterprise Frontier Safeguards (EFS, in beta).

**Entry 1.** Only `safeguards_storage` names our bucket on this workspace. Sent the detach:

```python
import anthropic

client = anthropic.Anthropic()

workspace = client.beta.organization.workspaces.update(
    "wrkspc_01JwQvzr7rXLA5AGx3HKfFUJ",
    inference_data_privacy={
        "safeguards_storage": {"type": "internal"},
        "human_review": {"type": "enabled"},
    },
    betas=["efs-2026-10-01"],
)
```

Read the setting back from `workspace.inference_data_privacy.safeguards_storage.type`. Included `human_review` as `enabled`, which turns Anthropic Human Review on again, since a detach that leaves it off might be refused.

**Entry 2.** The `internal` type means this workspace comes off EFS. The switch lags behind the request. Once it takes effect, new Sealed Safety Data lands in Anthropic-managed storage. The exception would be a workspace returning to Legacy Zero Data Retention (ZDR), which this one isn't.

**Entry 3.** Bucket status is `draining`, where it stays until we reattach it or delete its External Storage (Anthropic's record of the bucket). Leaving the bucket and its roles alone.

**Entry 4, later, with `slab/` and `media/` empty.** First delete of the External Storage returned 400, `external_storage_in_use`. The record shows `status.removal_started` as `true`, so there is no way back.

**Entry 5.** Resending the delete every few minutes. One attempt returned 503, which means nothing changed, so retried later.

**Entry 6.** Delete succeeded after roughly half an hour, in line with the 30 minutes or so that it can take. A refusal lasting beyond an hour would have gone to our Anthropic account team.